The quick start for Claude for Foundation Models (Swift, beta) is four statements long after the imports. It builds a `ClaudeLanguageModel` for `.sonnet5`, reading the key from the `ANTHROPIC_API_KEY` environment variable, opens a session, awaits a reply and prints its `content`. The `.apiKey` credential is meant for development.

```swift
import FoundationModels
import ClaudeForFoundationModels

let model = ClaudeLanguageModel(
  name: .sonnet5,
  auth: .apiKey(ProcessInfo.processInfo.environment["ANTHROPIC_API_KEY"] ?? "")
)

let session = LanguageModelSession(model: model)
let response = try await session.respond(to: "Plan a 4-day trip to Buenos Aires.")
print(response.content)
```